**Q: I use Claude Code every day, and I assumed paying through the API would make my spending easier to forecast than a Max plan, since I could tune things like caching myself. Am I thinking about this correctly?**

Kashyap Coimbatore Murali's Claude Code ROI guide argues the opposite. For regular Claude Code usage, it says Max subscriptions are often more predictable than API costs. The reason it gives is that individual developers can't control API optimizations like prompt caching, which makes a subscription simpler for daily development work. The guide lists Claude Max 5x at $100/month and Claude Max 20x at $200/month, while API usage is pay-per-token and varies by model. The author says "often", so this is a general tip, not a rule for every case.